**Q: Starting a fresh project today. Is Claude Haiku 4.5 the newest Haiku, or should I be picking something else?**

Claude Haiku 5.5 is the current Haiku model, so look at it first for new work. Claude Haiku 4.5 came out on October 15, 2025, and it is now classed as a legacy model. Its lifecycle status reads Active (legacy), which means you can still send it requests and existing integrations keep working. Anthropic's advice for anyone on Claude Haiku 4.5 is to consider migrating to Claude Haiku 5.5, and a migration guide covers what changes when you move from one model to the other.